**Is there a Claude plugin for UpHome, and can it change settings on my buildings?**

Yes, there is one, and no, it doesn't change anything. UpHome Control is listed in the Claude plugin marketplace, and its listing describes it as a way to ask Claude about the buildings, apartments and controllers you manage in UpHome Admin. The plugin is read-only, so it is meant for getting answers about what you manage and not for making edits. Availability is also limited by region: the listing says UpHome Control is for UpHome customers in the European Union.